# Design note: what counts as approval in a payments agent with async tools

**Context.** Our agent uses async tools on the Claude Messages API. A slow call, such as a request for a manager's approval, is answered immediately with `status: "running"`, and its outcome follows in another `tool_result`, called a late result.

**Problem.** Claude carries on while the approval call runs, and it can call a payment or refund tool before the approval has come through. Ordering in the conversation therefore guarantees nothing.

**Decision.** Application code is the primary safeguard. Any approval or check that a deploy, refund or payment requires is enforced in the function behind the tool. We don't count on Claude reading a result correctly and waiting. Our `issue_refund` tool shows the pattern. Its only input is the refund's ID. The function looks up whether that refund was approved, and when no approval exists it returns a result with `status: "failed"`.

**Not approval.** When Claude has ended its turn and a slow call finishes, we send a `user` message that has only late results. No person wrote that message. If Claude's next response contains a risky call, the message isn't treated as the user agreeing to it.

**Remaining risk.** Text in tool output can't bypass the check in our code. It can still sway which approved step Claude takes, which listed value it uses, and the timing. We lower that risk by distrusting all tool output, labeling third-party text with its origin and escaping angle brackets in it, and we accept that these measures don't remove it.